**Q: I can see `policy_attestations` in the types for beta user profiles, but how do I actually read or set it? And how would I take an attestation back?**

Pass the beta value `platform-efs-attestation-2026-11-05`, which is required both to read and to write `policy_attestations`. The field was added to beta user profiles in version 1.18.0 of the Anthropic TypeScript SDK (2026-12-07). That release also stopped the beta user profiles resource from sending a beta value by default, so you supply this one yourself.

Each value in `policy_attestations` is an object. To withdraw one, set it to null. The eligibility list methods (list, retrieve and download) are different: they send `platform-efs-attestation-2026-11-05` themselves.